Triage and architecture come first when Claude chains skills for a Zoom integration, and that step belongs to `zoom-general`. Authentication follows only on a condition: `zoom-oauth` joins if any protected resource access is required. The third step is choosing a single primary runtime/API skill, whether `zoom-meeting-sdk`, `zoom-video-sdk` or `zoom-rest-api`. Requirements then decide which event/media skills are added from `zoom-webhooks`, `zoom-websockets` and `zoom-rtms`. This ordering is the Sequencing list in the Query Routing Playbook of the partner-built Zoom plugin.